**Auto mode and built-in write tools in tasks**

Auto mode, in Claude Desktop 19.39161.1 or later on third-party (3P) deployments, hands decisions about built-in write tools to a safety classifier. When a task runs in Auto mode, the classifier decides whether each call to a write tool of a bundled MCP server goes ahead, and the user sees no prompt. This covers a scheduled task's run in the Claude tab, calls made by the task's subagents, and irreversible GitHub actions such as merging a pull request. Some tools still ask, including any set to `"ask"` in `toolPolicy`. Versions before 19.39161.0 ask before each call in Auto mode too.